**Suppose I have to cut off our staging environment's Claude API access in a hurry. How should Workload Identity Federation on Google Cloud be laid out so production keeps running?**

Give each environment its own federation rule. A federation rule determines which Google-signed identity tokens can be exchanged for a short-lived Claude API access token. When production and staging each have a separate rule, you can revoke the staging one and leave production unaffected. You don't need extra issuers for this: the single federation issuer `https://accounts.google.com` covers Cloud Run, GCE, Cloud Functions, App Engine and GKE with Workload Identity, and workloads are told apart by rules. Scope every rule narrowly, with an exact `claims.sub`, a `claims.email` and a pinned `audience`.